The back end of a recipe-planning service makes many calls to the Claude API. The team is about to let its restaurant clients pay for their own usage, and an engineer has drafted a change that attaches a new beta header to every outgoing call.

That change is broader than it has to be. The feature involved is Linked billing, which lets customers pay for a product's Claude usage through their own Claude organization. On the Claude API it is in beta, and its beta header value is:

```
user-profiles-billing-2026-10-01
```

Only requests that send `billing_policy` need this header. The engineer can add it where the code includes `billing_policy` and leave the service's other requests, which don't send that field, without it.